When a person asks Claude which GoHighLevel deals are stalled, stuck, forgotten or old, two things answer the question: a list of the deals that have sat too long in a single pipeline stage, and an explanation of what is holding each one. In MakeBox's Sales Pipeline for GoHighLevel plugin, the skill that provides both is called `find-stuck-deals`.